**Q: I'm looking at Anthropic's content policy enforcement cookbook, and I believe there's a script that tests it on every labeled example, launched from the cookbook's own folder. Have I got that right?**

Yes. In the claude-cookbooks repository, change into `capabilities/content_moderation/` and run:

```bash
python evaluation/run_eval.py
```

That command performs the full 22-sample evaluation. It runs the whole pipeline against the labeled samples in all three of the cookbook's domains: ad creatives, marketplace product listings, and user-generated comments and reviews. Keep the two working directories apart. Dependencies are installed with `uv sync --all-extras` from the repo root, while the evaluation script is started from `capabilities/content_moderation/`.